**Quick way to check if Claude can handle my data?**

Claude Academy's Claude 101 course gives four steps:

1. Find a dataset you've analyzed manually.
2. Create prompts asking Claude to do that analysis for you.
3. Compare Claude's results with your originals.
4. Note the patterns you see and refine your prompt accordingly.

Look beyond individual figures when you compare. One thing you might find is that Claude gets the right numbers but misses the overall patterns in the data, and a finding like that tells you what to adjust in your prompt.